# Code review: an optional unit for a Python Claude Agent SDK tool

The pull request adds a unit choice to a custom tool, which is a function that Claude can call. The starting code follows the standard Python pattern:

```python
from typing import Annotated, Any
from claude_agent_sdk import tool, create_sdk_mcp_server

@tool(
    "get_temperature",
    "Get the current temperature at a location",
    {
        "latitude": Annotated[float, "Latitude coordinate"],
        "longitude": Annotated[float, "Longitude coordinate"],
    },
)
async def get_temperature(args: dict[str, Any]) -> dict[str, Any]:
    return {"content": [{"type": "text", "text": "..."}]}

weather_server = create_sdk_mcp_server(name="weather", version="1.0.0", tools=[get_temperature])
```

The author proposes adding `"unit": str` to the dict and shortening the description to `"Weather"`.

**Comment 1: the schema form.** Every key in a name-to-type dict is required, so `unit` would not be optional. It should also accept only two values. Enums, ranges, optional fields and nested objects call for a full JSON Schema dict, which `@tool` takes directly:

```python
{
    "type": "object",
    "properties": {
        "latitude": {"type": "number"},
        "longitude": {"type": "number"},
        "unit": {"type": "string", "enum": ["fahrenheit", "celsius"]},
    },
    "required": ["latitude", "longitude"],
}
```

**Comment 2: the default.** Leaving `unit` out of `required` is the schema's half of making it optional. The handler does the other half by supplying the fallback value:

```python
unit = args.get("unit", "fahrenheit")
```

**Comment 3: the description.** Please keep the full sentence. The description tells Claude what the tool does and is what Claude reads when deciding whether to call it, and a single word says little.

**Comment 4: the name.** `get_temperature` can stay. Claude calls the tool by this identifier, so it has to be unique among your tools.